An IT administrator at a university reads her Slack workspaces through Terraform and wants to know what Claude Tag will actually use in each one, including anything handed down from the organization, and where each value originates.

The argument she needs is `include_inherited`, a boolean on the `anthropic_beta_claude_tag_slack_workspaces` data source of the Anthropic Terraform provider (public beta):

```hcl
data "anthropic_beta_claude_tag_slack_workspaces" "effective" {
  include_inherited = true
}
```

With `true`, each item's `settings` holds what applies in that workspace once the organization's Slack defaults are taken into account. Every member of `sources` then names the level that a value comes from.

With `false`, or with the argument left out, `settings` holds only what each workspace itself stores. That second view answers a different question: which values were stored on the workspace directly.